**Account-level scoping for Claude Tag**

Account-level scoping is how admins limit what Claude Tag, Claude in Slack, can see in a connected tool, and the method varies by tool. For Confluence or another wiki, grant the service account read access only to the spaces or pages meant for Claude. For Google Drive, share just the relevant folders with the dedicated Google account created for Claude. For project or ticket trackers, add the service account only to the projects it needs. Each change is made in the tool, on the account whose credential Claude holds.